A technical writer who uses Claude Code to edit her team's guides can't get signed in one morning. The login fails, and nothing on screen points to a clear reason. She has been retrying inside the same session and is wondering what to try next.

When a Claude Code login fails without an obvious cause, a clean re-authentication resolves most cases. It takes three steps. She runs `/logout` inside Claude Code, which signs her out completely. She closes Claude Code. Then she starts it again with `claude` and goes through the authentication process from the beginning.

If the browser doesn't open by itself during that new login, pressing `c` copies the OAuth URL, the sign-in link, to her clipboard so that she can paste it into a browser.